**The judge and unverified claims in the Claude Cookbook RAG evaluation**

The judge model in the Claude Cookbook's Retrieval Augmented Generation (RAG) guide, published July 2, 2024, was Claude 3.5 Sonnet in the recorded run, and it could fail an answer that held the right core point. One generated answer correctly said that Claude's response can be pre-filled using the assistant role. It also added claims about system prompts, simulating conversations and `max_tokens` that the reference answer did not contain. The judge treated those unverified additions as potential misinformation about Anthropic's documentation and marked the whole answer incorrect.